**Q: Subframe plugin for Claude: account needed? And tool calls are uncapped whatever plan I'm on, correct?**

Yes to both. The Subframe plugin, which designs and edits UI on a design canvas in chat, requires a Subframe account. Its listing in the Claude marketplace also states: "No limit on MCP tool calls, on every plan." The plugin's tools include `design_page`, `edit_page` and `create_component`, and the absence of a limit on MCP tool calls applies to every Subframe plan, so you don't need a particular plan to get it.